**Walkthrough: correcting a code migration while it runs in Claude Managed Agents**

An engineer needs to move a repository's tests to a new test framework, and uses Claude Managed Agents (beta) on the Claude API to do it.

Weeks earlier, her team defined an agent, the reusable bundle of model, system prompt, tools, MCP servers and skills. They chose `claude-sonnet-5-6` as its model. Because an agent is created once and referenced by ID across sessions, she defines nothing new today.

She launches a session by pointing to that agent and to the team's environment, the configuration that says where sessions run. The session is now a live agent instance inside that environment, dedicated to this one task and producing its outputs.

Her instruction, "Convert the tests in the billing folder," goes in as an event. Events are the messages between her application and the agent, and they cover user turns, tool results and status updates. The agent runs tools on its own, and results stream back through server-sent events (SSE).

Twenty minutes in, she remembers a naming convention that she forgot to mention. She sends another user event, which guides the agent while it continues running. Later her lead decides that the authentication tests matter more. This calls for a change of direction, so she interrupts the session and gives the new target.

The next morning a colleague asks what happened overnight. The Managed Agents service keeps the session's event history, so her application fetches it in full and shows him the exchange.